**Can someone give me the three-way split for handling a response with a result-less `server_tool_use` or `mcp_tool_use` block in an async tool loop?**

Read `stop_reason` on the Claude Messages API response, then do one of these:

- **`pause_turn`:** send the response back with no `user` message after it.
- **`tool_use`:** answer the response's `tool_use` blocks together in one `user` message, and don't hold a wait call.
- **Anything else, such as `max_tokens`:** leave the response out of `messages`.

The block counts as having no result when no later block in the response carries its `id` as `tool_use_id`. The API runs that server tool or MCP connector call on the next request. Until nothing is unfinished, any `user` message you send can hold only `tool_result` blocks.